**Q: Got a Slack channel ID. Fastest way to check whether Claude Tag has it set up?**

Use List Slack Channels in Anthropic's beta Organization API and pass `slack_channel_id` as well:

```
GET /v1/organizations/claude_tag/slack_channels
```

Normally this endpoint lists all the set-up channels of one Slack workspace. Adding `slack_channel_id` turns the request into a lookup of a single channel by its Slack identifiers. The `data` field of the response then contains that channel if it is set up for Claude Tag, and `data` is empty if it is not. The pagination parameters `limit` and `page` are ignored on this kind of request, so there is no reason to send them.